Each time a wedding-planning marketplace signs a new vendor, an onboarding job should give Claude read access to that vendor's site without anyone touching a settings page.

The Claude Tag API handles this by adding a domain entry, a rule in a Bundle that allows or blocks requests. The API is a beta for Claude Enterprise organizations only. Send an Enterprise Admin API key and the Claude Tag API headers with this request:

```http
POST https://api.anthropic.com/v1/organizations/claude_tag/bundles/{bundle_id}/domains

{"match": {"hosts": ["vendor.example.com"]}, "action": {"type": "allow"}}
```

Both objects in the body are required. `match` selects the requests, and `action` says what to do with them: `{"type": "allow"}` creates an allow entry, while `{"type": "block"}` creates a block entry. The response is the new entry, so the job can store its `id` next to the vendor's record.